**Q: If I disable WebFetch in Claude Code, do I lose web search too? I assumed the two tools go together.**

They are separate tools, and you can turn one off while keeping the other. Set the environment variable `CLAUDE_CODE_DISABLE_WEB_FETCH` to `1` and Claude Code switches off its WebFetch tool. The WebSearch tool remains available. You need Claude Code v2.1.285 or later for this variable, so update first if your install is older.

```bash
export CLAUDE_CODE_DISABLE_WEB_FETCH=1
claude
```

In Windows PowerShell, run `$env:CLAUDE_CODE_DISABLE_WEB_FETCH = "1"` and then start `claude` from the same shell.